**The screen or a chosen rectangle**

Claude's computer toolset in the beta Messages API separates capturing the screen from capturing a part of it. For a chosen rectangle, defined by (x0, y0, x1, y1), the tool is `zoom`. For an image of the screen without naming any region, the tool is `screenshot`, described simply as "Take a screenshot of the screen," with `BetaComputerScreenshotInput` as its input type.

```
type: "tool_use"
id: string
input: BetaComputerScreenshotInput
name: "screenshot"
toolset_name: "computer"
caller: optional BetaToolUseCaller
```